**Q: What got Claude through Magnific's internal approvals outside of engineering?**

Two things did: zero data retention, and the option to run Claude through Magnific's existing Google Cloud agreement on Vertex AI. Together they cleared Claude with three parties at the company, namely Legal, the data protection officer and Finance. The Google Cloud agreement was one that Magnific already had in place. Magnific is the AI creative platform based in Málaga, Spain, whose Magnific Agent is built on Claude. The technical case for Claude came from blind human evaluations, in which the Claude-powered agent scored 88.9 out of 100 in the first round.